**My Claude Code prompt suggestions vanished late in a heavy day of work, and I never touched a setting. Is something broken?**

It may be the built-in pause. Claude Code stops showing prompt suggestions, the grayed-out predictions in the prompt input, while your account is close to its usage limit or has reached it. If you want them to continue as you approach the limit, set `CLAUDE_CODE_ENABLE_PROMPT_SUGGESTION` to `true`, for example in `~/.claude/settings.json`:

```json
{
  "env": {
    "CLAUDE_CODE_ENABLE_PROMPT_SUGGESTION": "true"
  }
}
```

The value `true` only postpones the pause: it doesn't apply while you are near the limit, but it can still apply once you actually reach the limit.